**Q: My generated Word file has a table of contents, but it broke after I added my own style to the headings. What's going on?**

The custom style is the likely cause. The DOCX Library Tutorial (`docx-js.md`), part of the docx skill in the resume-generator demo of anthropics/claude-agent-sdk-demos, warns that when you use `TableOfContents` from the `docx` JavaScript library, heading paragraphs must use `HeadingLevel` only. Adding a custom `style` to them breaks the TOC. The TOC also needs headings to exist in the document.

```javascript
new TableOfContents("Table of Contents", { hyperlink: true, headingStyleRange: "1-3" }),

// Wrong
new Paragraph({ heading: HeadingLevel.HEADING_1, style: "customHeader", children: [new TextRun("Title")] })

// Correct
new Paragraph({ heading: HeadingLevel.HEADING_1, children: [new TextRun("Title")] })
```

Remove the `style` property from each heading paragraph and keep the `heading` property.